**Q: Quick spec check on Claude Sonnet 4.6: how much can go in, how much can come out, and which thinking mode should I pick?**

Claude Sonnet 4.6 has a 1M-token context window and can produce up to 128K output tokens. For thinking, it supports adaptive thinking, and that is the recommended mode for this model.

It is a previous-generation Sonnet. The current one is Claude Sonnet 5.6 (`claude-sonnet-5-6`), which has the same 1M context and 128K max output, so those two limits don't distinguish the models. To confirm a model's live limits in code, query the Models API, where `max_input_tokens` gives the context window and `max_tokens` gives the max output.